The `betas:` argument is accepted by two Message Batch methods under `$client->beta->messages->batches` in the Claude API PHP SDK: `create()` and `resultsStream()`. Apart from the `beta` segment in the path and that argument, the names match those of the non-beta `$client->messages->batches`, so code written for one reads much like code written for the other.

```php
$batch = $client->beta->messages->batches->create(requests: [...], betas: [...]);

foreach ($client->beta->messages->batches->resultsStream($batch->id, betas: [...]) as $entry) {
    echo $entry->customID, "\n";
}
```